**Q: I'm running a comparison across earlier Claude Opus versions. What are the exact IDs from 4.6 up to 5.5?**

Each version has its own model ID on the Claude API:

| Model | Model ID |
|---|---|
| Claude Opus 5.5 | `claude-opus-5-5` |
| Claude Opus 5 | `claude-opus-5` |
| Claude Opus 4.8 | `claude-opus-4-8` |
| Claude Opus 4.7 | `claude-opus-4-7` |
| Claude Opus 4.6 | `claude-opus-4-6` |

Watch the Opus 5 entry: its ID ends at the single digit, with nothing after it. Take all five strings as written, because constructed IDs lead to API errors. None of these is the default Opus. If you also want the model that plain "Opus" refers to in your comparison, add Claude Opus 5.6, `claude-opus-5-6`.